A scientist who wants organized training in working fluently with AI, and who can set aside roughly 3 hours, can find it on Claude Academy. The material is spread over 40 lessons that form one structured program. No completion badge is awarded at the end, so the course will not produce a badge to display. The program is in beta and is titled AI Fluency for Scientists.